Refresh and expiry of subscriber API credits, the Claude API credits included with Claude Max, Ultra, and Team plans, both follow the plan's billing cycle. New credits arrive shortly after the plan payment is processed. Whatever is unused at the end of the cycle expires, and nothing rolls over. Annual plans run on a monthly rhythm instead: credits arrive monthly and unused amounts expire monthly.